The message `Plugin "<name>" not found in any marketplace` means that Claude Code searched your marketplaces (plugin catalogs) for a plugin name and none of them had it. A successful lookup behaves differently: Claude Code opens that plugin's details in the `/plugin` panel. Both results come from searching by name in a session with this command:

```
/plugin install <name>
```